**Q: I'm creating my first Claude Code cloud environment and don't know what to put in it. Can Claude fill it in for me?**

Claude can propose the settings. A cloud environment is the configuration that a cloud session runs in, such as its network access, environment variables and setup script. In the **New environment** dialog, select the **Set up with Claude** button, then send the message that is already filled in for you.

That button covers new environments. For a personal environment you already have, start a cloud session that uses it and describe the change you want:

```text
The build can't reach our package registry. Update this environment so it can.
```

Either way, Claude's proposal comes as a card, which you should review before you accept it.